**Node identity for Claude Managed Agents sandbox nodes**

The node IAM role or service account on Kubernetes nodes that run Claude Managed Agents sandboxes should carry no permissions beyond pulling images and writing logs. On EKS, set the instance metadata hop limit to 1 with IMDSv2 only, which keeps a pod from reaching the node's credentials even if a policy slips. On GKE, use metadata concealment or Workload Identity, which the sandbox nodes need anyway.